**Q: I've run a few software rollouts. How did Brainlabs structure the relationship between Claude Cowork and skills, and how did it bring staff outside engineering along?**

Brainlabs, a media agency of roughly 1,000 people, treated Claude Cowork as the foundation and skills as the layer on top. Cowork is where employees hand off recurring tasks and pick up finished work, while skills are the custom extensions to Claude's capabilities that employees authored for particular jobs. As Cowork went live across the workforce over four weeks, Brainlabs ran workshops for strategists, planners and creative leads. According to Anthropic's case study, those sessions walked people through how Claude could plug into the tools they were already using.